Activity Feed coverage of Inference hooks (Claude Enterprise) narrows during a circuit breaker trip. As long as the breaker is tripped and the AI security server is not being contacted, no per-request activities are written. The trip activity, `inference_hooks_circuit_breaker_tripped`, is what the feed has for that period, and recording it needs the Compliance API enabled. If the breaker later resets through automatic recovery, that event goes unrecorded in every mode.